A 400 `invalid_request_error` is what Claude Managed Agents returns when an `allowed_domains` or `blocked_domains` list on `web_search` or `web_fetch` breaks the domain list rules. The check runs on agent create and update, and on session create and update when the request supplies `tools`. The message identifies the list and the zero-based index of the offending entry, as in this example for an IP address in first position:

```
allowed_domains.0: IP addresses are not supported...
```